**Where do adverse event reporting and sample size land in a protocol from the clinical-trial-protocol skill, and what else is in the back half?**

Adverse event and serious adverse event (AE/SAE) reporting is in Section 9, and sample size is in Section 10. For the clinical-trial-protocol skill in Anthropic's anthropics/healthcare repository, Sections 7-12 are:

- Section 7: Study Intervention
- Section 8: Study Intervention Discontinuation and Participant Discontinuation/Withdrawal
- Section 9: Study Assessments and Procedures (with AE/SAE reporting)
- Section 10: Statistical Considerations (with sample size)
- Section 11: Supporting Documentation and Operational Considerations
- Section 12: References

Sections 7 and 8 come from Step 3 in `03_protocol_intervention.md`, while Sections 9-12 come from Step 4 in `04_protocol_operations.md`.